**Q: Is there a per-tool switch so big arguments come through while Claude is still writing them? I run my own streaming loop in Python.**

Yes. Put `"eager_input_streaming": True` in the definition of each user-defined tool that you pass to `client.messages.stream(...)` in the Anthropic Python SDK. It sits at the same level as `name`, `description` and `input_schema`:

```python
tools = [{
    "name": "write_file",
    "description": "Write text to a file at the given path",
    "eager_input_streaming": True,
    "input_schema": {
        "type": "object",
        "properties": {"path": {"type": "string"}, "contents": {"type": "string"}},
        "required": ["path", "contents"],
    },
}]
```

Large inputs then stream as they are generated. The switch moves one job onto your side: with eager streaming on, the Claude API server stops validating the tool input. Your application has to check the parsed arguments itself before it executes the tool.